**The edge limit's narrow role in Claude image sizing**

The edge limit caps each side of an image that Claude processes, at 1,568 px on the standard tier and 2,576 px on the high-resolution tier. It determines the final size only when an image is elongated, as panoramas and tall phone screenshots are. A 4000×500 panorama on a standard-tier model stops at 1568×196, costing just 392 visual tokens. Nearly all other photos and screenshots hit the visual token limit, a budget of 28×28 pixel patches, before their sides reach the cap.